# Decision Guide: What the Owner Approves in grow-pipeline

An owner running `grow-pipeline`, the funnel-filling skill in Anthropic's Small Business plugin, faces a series of gates, which are pauses where the work waits for a decision. This guide covers the targeting, list, sending and CRM decisions.

**Does the market read change the target?** After researching competitors and the market, Claude is instructed to show the findings and ask this one question. If nothing material moved, Claude is to report that in three lines and proceed. A quiet market does not stall the chain.

**Is the customer profile right?** One correction pass is offered before the prospect list is built. The skill says a remark such as "yes, but not the ones under 10 employees" is worth more than any enrichment.

**Is the list ready?** No copy is written until the owner approves it.

**Should the list go into HubSpot?** This takes a separate yes, and the request states the count of contacts and companies. Saying no is fine, since the XLSX file is the deliverable.

**Should this batch be sent?** The owner gives an explicit yes for that specific batch after being told how many messages it holds, who receives them, on what schedule, and from which account.

**Should the follow-ups go too?** A yes to message one does not extend to them. They are either confirmed separately or left as drafts.

**Should the activity be written to the CRM?** CRM writes need approval, and the creation of a contact is announced before it happens. Two limits apply at this step regardless: deal stage and deal amount are proposed but never written, and nothing is ever deleted.